**Q: Can a beta header alone make a Claude Messages API request fail? I assumed one that doesn't apply to my organization would be quietly ignored.**

It can fail the request, and `thinking-display-titles-2026-12-01` is an example. When a HIPAA-enabled organization sends that beta header, the API returns a 400 error.

The header belongs to thinking titles, which give an app a short status line to show while Claude reasons before answering. Thinking itself is HIPAA eligible on `/v1/messages`, but titles are excluded from that eligibility. A HIPAA-enabled organization fixes the error by removing `thinking-display-titles-2026-12-01` from its requests. The `thinking` field can stay, because the restriction is on titles and not on Claude's reasoning.